**Q: Presumably the Thomson Reuters Cowork pilot ran on dummy files at first?**

It didn't. From the start of the pilot, Thomson Reuters connected Cowork, Anthropic's product that lets Claude complete tasks autonomously, to real systems like Microsoft 365. CTO Joel Hron told Anthropic that this was done so teams could work against live documents and spreadsheets, "not sandbox examples." He explained the reasoning this way: "For us, the question was not whether it was interesting. It was whether it delivered value under real conditions." The participants were a small group of employees who were already sophisticated Claude users.